Approving everything automatically erases the difference between two tool permission policies in Claude Managed Agents (beta): `always_ask` ends up acting as `always_allow`. The client still owes an answer whenever the agent's built-in or MCP tools request confirmation, so write a handler that can deny as well as allow. The calls it must cover are those marked `ask` in `evaluated_permission`, arriving as `agent.tool_use` or `agent.mcp_tool_use` events.